`CLAUDE.md` in Anthropic's `anthropic-sdk-rust` repository assigns the mapping from a response to an error to generated code. That code chooses the error by HTTP status and, where the spec declares error codes, by the code as well. A code unknown to this version of the SDK gets the error for its status. Because the error for a status or a code is generated from the spec, contributors do not hand-write one, and a new one is a spec change.